**We turned traces off in our admin settings for Claude for M365, yet our collector still gets log entries with no event name. Where are these coming from?**

Those are the add-in's own diagnostic log records. Every custom OpenTelemetry collector receives them at `{your_url}/v1/logs`, however it was configured, and that includes a collector whose administrator-managed settings document turns traces off. The add-in sends one when it logs a warning or an error. The missing name is expected. The `office_agent.*` log records that report prompts, model calls, and tool calls, such as `office_agent.user_prompt` and `office_agent.tool_result`, carry an `event.name` attribute, while diagnostic records have none. You can use that difference to tell the two kinds apart.